# Design note: data going in and out of the early Anthropic Python SDK

This note traces how the Anthropic Python SDK (anthropic-sdk-python) changed its handling of request and response data between August 2023 and January 2024.

**Pydantic.** Pydantic is a Python library for typed data models, whose classes are called BaseModels. The SDK added support for Pydantic v2 in version 0.3.10 on 2023-08-16. Forwards-compatible Pydantic methods followed in 0.3.14 on 2023-10-11.

**Requests.** Version 0.6.0, released 2023-11-08, supported passing BaseModels to request params at runtime. It also improved the file upload types.

**Parsed responses.** Some response properties are nullable, which means that they may hold no value. Version 0.9.0 (2024-01-08) added `None` as their default value.

**Binary responses.** The 0.6.0 client allowed binary returns and accepted a chunk size for binary responses.

**Raw and custom responses.** A raw response is the HTTP-level response object, as opposed to the parsed result. Support here grew in three steps:

1. Version 0.6.0 (2023-11-08) supported accessing raw response objects.
2. Version 0.10.0 (2024-01-18) added streaming of raw responses.
3. Version 0.13.0 (2024-01-30) supported parsing custom response types.

**Consequence for wrappers.** A library that wraps one of these early releases should state its lowest SDK version per capability. A wrapper that only passes BaseModels and reads raw or binary responses depends on 0.6.0. Relying on the `None` defaults moves the requirement to 0.9.0, streaming raw responses moves it to 0.10.0, and parsing custom response types moves it to 0.13.0.